**`POST /rest/api/3/issue`**

`POST /rest/api/3/issue` creates one Jira Cloud issue and returns `{key,id,self}`. The `jira-api` skill in Anthropic's anthropics/claude-tag-plugins repository gives the body as:

```
{"fields":{"project":{"key"},"issuetype":{"name"|"id"},"summary","description":<ADF>,"priority":{"name"},"labels":[],"assignee":{"accountId"},"components":[{"name"}],"fixVersions":[{"name"}],"parent":{"key"},"customfield_NNNNN":...}}
```

ADF is Atlassian Document Format, a JSON tree used for the description. The issue type can be given by name or by id. A bulk version, `POST /rest/api/3/issue/bulk`, takes `{"issueUpdates":[{"fields":{...}}, ...]}` and creates up to 50 issues.